Priya builds a release assistant on the Agent SDK. It already calls the Claude API, but now it must also clone a private git repository, query a staging database, and hit an internal deployment API. Her first draft pastes three tokens into the container's environment, where the agent could read them.

Agents built with Claude Code or the Agent SDK often need this kind of authenticated access, and two main approaches keep the secrets out of their reach. The first is custom tools: an MCP server or custom tool passes the agent's request to a service outside its security boundary, where credentials get added. The second is traffic forwarding: the agent's HTTPS traffic goes through a TLS-terminating proxy, which decrypts it, can insert credentials, and re-encrypts it. Custom tools avoid TLS interception. Forwarding covers any HTTP-based service without tool code but brings certificate management work.